"Interoperability over optimization" is the Model Context Protocol (MCP) design principle that favors features that degrade gracefully over features that only work when every participant is equally capable. The reason is the range of environments involved: MCP runs across clients, servers and models whose sophistication varies widely, so equal capability among participants cannot be assumed.